The Claude desktop app is optional. Anthropic's Claude product overview page answers the question "Do I need the desktop app?" with "No", explaining that Claude runs on the web and on mobile. The mobile platforms it names are iOS and Android. People who want to explore all of the app options are sent to Anthropic's Download page.